**Q: I moved our self-hosted Claude Managed Agents server to the latest release, yet `check-mail` keeps printing `the server does not offer the upgrade`. What did I miss?**

That message isn't about your release. "The server" in it is the mail server, and "the upgrade" is STARTTLS, which switches a mail connection over to TLS. The mail server isn't offering STARTTLS on the port you configured.

You can fix it in one of two ways. Point `mail.host` at a mail server that offers STARTTLS, or set `mail.port` to a port on your current mail server that does. Port `465` isn't an option, because it causes its own settings error, whose fix is port `587`. The same message also appears in the server log. Restart the Managed Agents server after the change.